An organization admin in the Claude Console made an admin key in the spring, enabled the Compliance API in the summer, and now finds that the key cannot read activity events. The spring key was created while the Compliance API was off, so it lacks `read:compliance_activities`, and enabling the API later adds nothing to it. The fix is a new Console Admin API key (`sk-ant-admin01-...`), created now that the Compliance API is on, which can call the Activity Feed.